To see which GitHub accounts have the Claude GitHub App installed, and which of them are linked to your Claude organization for Claude Tag, check the GitHub table under **Organization settings > Git providers**. Linked accounts have the status **Connected**, accounts still waiting show **Not linked**, and each is typed **Organization** or **Personal**. The accounts are listed after you finish the GitHub authorization, which begins with **Connect** beside the **GitHub** heading, a button labeled **Add organization** once an account is connected.